**Am I right that the Tumblr Posts Skills plugin can write promotional posts, with commercial offers disclosed?**

You are right. Tumblr Posts Skills - Automations.app, a plugin in the Claude marketplace on claude.com, includes a skill named tumblr-campaign-announcement. Its listing says the skill writes four kinds of content: Tumblr-native launch posts, product announcements, creator drops and clearly disclosed commercial offers. Disclosure is part of the listing's own wording for that last category, so the commercial offers that the skill is described as writing are ones whose commercial nature is made clear to readers.